**Worked example: identifying Claude Tag API IDs by prefix**

An engineer inherits a spreadsheet of identifiers for the Claude Tag API, the beta API for managing Claude Tag in Slack in Claude Enterprise organizations. The column labels are gone, so she sorts the values by how they begin.

| Begins with | What it identifies | Path placeholder |
| --- | --- | --- |
| `slch_` | Channel, API-issued | |
| `slws_` | Slack workspace, API-issued | |
| `capp_` | Bundle | `{bundle_id}` |
| `btgt_` | Bundle target | `{target_id}` |
| `apc_` | Bundle credential | `{credential_id}` |
| `apr_` | Domain entry | `{domain_id}` |

A Bundle holds credentials and domain entries, and a target links it to a channel or workspace.

The remaining rows come from elsewhere. Values starting with `C` or `G` are Slack's channel IDs. Those starting with `T` are Slack's workspace IDs, also known as team IDs because "team" is the word Slack's API uses, and `E` marks an Enterprise Grid. She discards a `wrkspc_` row, which names an unrelated Claude Platform workspace.

Next she tries some of the values and interprets the results:

- An `apr_` value placed in `{credential_id}` isn't a valid credential identifier, so it gets `400`.
- A valid `apc_` value paired with the wrong `capp_` gets `404`, since that Bundle doesn't hold it. Domain entries follow the same rule.
- A valid `slws_` value gets `404` because it matches none of her organization's workspaces.
- A `btgt_` value gets `404` after being detached. Belonging to another Bundle, or pointing at a channel or workspace no longer set up in Claude Tag, would look identical.
- A `capp_` value owned by another organization gets `404`, just as a nonexistent one would, even though her well-formed request contained other errors too.